The `read_only` field on a Claude Tag Bundle credential tells where that credential is changed. When `read_only` is true, the credential is changed in claude.ai. The rule is part of how Update Bundle Credential works, the endpoint in Anthropic's beta organization API at `POST /v1/organizations/claude_tag/bundles/{bundle_id}/credentials/{credential_id}` that changes a Bundle's credentials.